**Could someone show me a curl command for removing a Plugin installation setting in Claude Enterprise? I'd like to try it in a terminal before I write any code.**

This command calls the Remove Plugin Installation Setting endpoint of the Claude Plugins API:

```bash
curl https://api.anthropic.com/v1/organizations/plugins/$PLUGIN_ID/installation_settings/$TARGET \
    -X DELETE \
    -H 'anthropic-version: 2026-10-21' \
    -H "Authorization: Bearer $ANTHROPIC_API_KEY"
```

Set `PLUGIN_ID` to the ID of an organization-owned Plugin, which starts with `plugin_`. For `TARGET`, use the word `organization` to drop the organization-wide setting, or an RBAC Group's ID starting with `rbac_group_` to drop that group's setting. `ANTHROPIC_API_KEY` must hold an Admin API key with the `write:plugins` scope. The Plugins API is unavailable to Claude Platform (Claude Console) organizations and to organizations with HIPAA readiness enabled.